Dark mode support is required in MCP Apps for Claude: every view must work in both the light theme and the dark theme. The way to achieve this is to use the host's style tokens, which adapt to the theme automatically, and never to hardcode colors. Developers should test the app in both modes.